**An error and no token: start the turn over**

An error handler around a Claude SDK call might look for a resumption token so that it can continue from the last pause. It won't find one if the failure came from a request that the SDK sent to resume the turn: the call hands back the error alone. The correct response is to begin the turn again. This is the behavior of the Resumable Messages beta under the SDK's automatic resuming.